# Code review: a Python worker that switches memory off

The pull request below starts a self-hosted worker for Claude Managed Agents (beta on the Claude API). Its sessions attach memory stores, which the worker is responsible for downloading and syncing.

```python
async with AsyncAnthropic(auth_token=environment_key) as client:
    worker = EnvironmentWorker(
        client,
        environment_id=environment_id,
        environment_key=environment_key,
        workdir="/workspace",
        memory_sync_interval=None,
    )
    await worker.run()
```

**Blocking: `memory_sync_interval=None`.** This disables memory support entirely (TypeScript uses `null`, Go uses `-1`) and suits only workers whose sessions attach no stores. Here the agent would run without its stores while its system prompt still described them.

**The stated motive was failing work items.** With memory support on, a work item lacking a `secret` fails when its session has stores attached. Forward the work item's secret to the worker instead of disabling memory.

**Concern about deleted memories.** That is the job of `memory_sync_deletions`. The default `"enabled"` deletes a memory from the store after a later sync confirms the local file is still gone, `"disabled"` never deletes, and `"log_only"` just logs. Uploads and downloads continue in each mode.

**Shutdown.** A worker that is killed skips teardown, losing unsynced edits and leaving store directories behind. Run the worker as a task and handle `SIGINT` and `SIGTERM`.

The suggested revision imports `EnvironmentWorker` from `anthropic.lib.environments` and needs `/workspace` to exist beforehand:

```python
environment_key = os.environ["ANTHROPIC_ENVIRONMENT_KEY"]
environment_id = os.environ["ANTHROPIC_ENVIRONMENT_ID"]
async with AsyncAnthropic(auth_token=environment_key) as client:
    worker = EnvironmentWorker(
        client,
        environment_id=environment_id,
        environment_key=environment_key,
        workdir="/workspace",
        memory_sync_interval=10,  # seconds
        memory_sync_deletions="log_only",
    )
    task = asyncio.create_task(worker.run())
    loop = asyncio.get_running_loop()
    for signum in (signal.SIGINT, signal.SIGTERM):
        loop.add_signal_handler(signum, task.cancel)
    with contextlib.suppress(asyncio.CancelledError):
        await task
```

It syncs at most once every 10 seconds and logs deletions without performing them.